**Comparison: How Three Ahrefs Skills Judge Their Candidates**

Three skills in Ahrefs Skills - Automations.app, a plugin of twelve read-only Agent Skills in the Claude marketplace on claude.com, each work through a set of SEO (search engine optimization) candidates. They differ in what they examine, what they do with it, and which criteria they apply.

| Skill | Works on | Action | Criteria |
|---|---|---|---|
| `ahrefs-keyword-research` | Ahrefs keyword clusters | Finds | Intent, country, volume, Traffic Potential, SERP fit |
| `ahrefs-content-gap` | Ahrefs Content Gap opportunities | Prioritizes | Competitor relevance, SERP evidence, business fit |
| `ahrefs-internal-links` | Ahrefs Site Audit Link Opportunities | Reviews | Relevance and canonical destination checks |

The SERP, or search engine results page, figures in two of the three. Keyword research uses SERP fit as one of five ways to find clusters of related terms, while the content gap skill uses SERP evidence as one of three grounds for ranking opportunities.

Relevance also appears twice, in different forms. For `ahrefs-content-gap` it is competitor relevance, weighed alongside SERP evidence and business fit. For `ahrefs-internal-links` it is a relevance check on each Link Opportunity, paired with a check of the canonical destination, the preferred URL for the page being linked to.

Some criteria belong to a single skill within this trio. Country, volume, intent and Traffic Potential are listed for `ahrefs-keyword-research`. Business fit is listed for `ahrefs-content-gap`. The canonical destination check is listed for `ahrefs-internal-links`, which is also the one of the three that draws on Site Audit's Link Opportunities.